`"product_surface": "cowork"` marks a local session that ran in Cowork in Claude Desktop on the user's machine. The example response of the Claude Compliance API's List local sessions endpoint (`GET /v1/compliance/apps/sessions/local`) shows such a session, with these three fields among others:

```json
{
  "product_surface": "cowork",
  "created_at": "2026-07-09T14:02:11Z",
  "updated_at": "2026-07-09T15:47:33Z"
}
```

Both timestamps use RFC 3339 format in UTC. `created_at` is the time of the first retained inference call, and `updated_at` is the time of the last, which on the list endpoint is a lower bound.